A bug ticket at a screenwriting-feedback platform reads "can't submit our reply to the safety review, permission denied". The developer assigned to it starts auditing roles and is about to issue fresh credentials.

One check comes before that work. The review is a Safety Case in Enterprise Frontier Safeguards (EFS), which the platform offers to its customers, and the failure is a 403 error on responding to it. The developer finds out who reviews this particular case. Here it concerns a film studio, and the studio reviews that Safety Case from its own bucket.

In that arrangement the response belongs to the customer. The platform leaves it to the studio and sends no reply of its own. This applies only where the customer reviews the Safety Case from their own bucket.